"Replace your own CA" is one of three procedures for moving a running Claude Enterprise MCP tunnel to a new certificate authority (CA), and it covers installs that were given a CA and its key. Its siblings are "Replace the CA that setup created", for installs given no certificate, and "Replace the CA of your server certificate", for installs given a server certificate. An install made with `kubectl apply` or Kustomize never chooses among them: it takes the server-certificate procedure with the Helm steps.